**Tracing what happened inside a server-side fallback response**

*I've run Claude API workloads for a while and recently enabled the server-side fallback beta. Since only one response comes back, how can I tell which models were tried and why they declined?*

Two parts of the response record the attempts. `usage.iterations` lists every model that ran, in the order they ran. The `fallback` blocks tell you the category of each refusal. Read together, they show how the request moved from the model you requested to the fallback models the API retried it on.

If a fallback model answered and you see no `fallback` block, look for a `fallback_message` entry. Sticky routing sent that turn directly to the fallback model, so no model declined.